An online game studio runs dozens of Slack channels with names like `#incident-login` and `#incident-payments`. Kofi, an Owner of the studio's Claude organization, has been rebuilding the same set of tools and instructions for each one and expects to spend his afternoon on copies.

One Claude Tag bundle covers them all. A bundle is a named set of connectors, repositories, allowed domains, plugins and instructions for one kind of work, and a single bundle can apply in many places.

Kofi creates one incident bundle on the **Bundles** tab under **Claude's access** at `claude.ai/admin-settings/claude-tag`. He could add the channels individually. Because he is an Owner, he can also apply the bundle to every channel whose name matches a pattern, which suits the shared `incident-` prefix of these channels.